**Q: I assumed Claude on Android could log my weight and meals into Health Connect for me. Is that right?**

No. Claude's access to Health Connect, Android's central health data platform, is read-only: it cannot write or modify entries. With your permission, Claude for Android can read what is already recorded in these categories, among others:

- **Body measurements:** weight, height, body mass index and body fat percentage
- **Sleep:** total sleep time, sleep stages and time in bed
- **Nutrition:** calories consumed, macronutrients, hydration and, if you track them, micronutrients

Claude can therefore analyze the weight and meal data you've recorded, but it can't add to it. Health features are in beta for Pro, Max and Ultra plans only, need Android 14 or later, and are limited to users in the US.